Claude Code routines can't be triggered across organizations from a `limited` cloud sandbox in Claude Managed Agents (beta). For a trigger request, the routine's token counts as the key. If that token belongs to an organization other than the session's, the request fails with 403, and trusting that organization does not lift the error. It reaches sandboxes in stages from December 14, 2026, so move such a request even while it still works.